**Keeping one client's misuse from affecting every client**

Imagine a company that sells a comic-script drafting tool to thirty independent publishers, all served from one Anthropic organization. The lead developer worries that one publisher's misuse could bring a safety response that hits the other twenty-nine as well.

User profiles on Claude Platform address this. They are meant for code that serves end customers, such as a platform, a gateway or resold API access. When each request is attributed to a specific customer, a safety enforcement action can apply to that customer instead of the whole organization.

The setup has two parts. Register each publisher once with `POST /v1/user_profiles` and store the `uprof_` ID it returns. On the Claude API, send that ID in the `anthropic-user-profile-id` header on every request made for that publisher. A request without a profile is not attributed to any customer.